**Problem: the prompt is unchanged, `diagnostics` is `null`, and the Claude API still reads nothing from cache**

*What you see.* Your Messages API request sent the previous response's `id` in `diagnostics.previous_message_id`. The response has `"diagnostics": null`, but `usage.cache_read_input_tokens` is zero or close to it.

*Why the two values can disagree.* They measure different things. Cache diagnostics reports whether your request changed relative to the earlier one, while the cache read count in `usage` reports whether the prompt cache actually hit. An unchanged request can still miss.

*Cause.* On a turn that passed a real id, `null` with few or no cache reads means the two requests match but no cache entry was there to read. There are two explanations: the entry had already expired, or the prompt falls below the minimum cacheable length. Editing your system prompt or tool list is the wrong place to start. For contrast, the same `null` beside a high read count simply means the cache hit.

*Confirm that you are really in this case.* The pairing of diagnostics with read tokens is meaningful only when a real `previous_message_id` was sent and a comparison finished. Rule out these look-alikes:

- `{"cache_miss_reason": null}` is not the same as a `null` `diagnostics` field. It means the comparison was still pending when the response was produced, so check the next turn.
- A `type` of `previous_message_not_found` or `unavailable` means no comparison was produced at all, so the result says nothing about whether the requests match.
- A request that sent `previous_message_id: null` had nothing to compare against.